**Channel memory and brand voice in Claude Tag**

Channel memory in Claude Tag holds what a team has told @Claude to remember for a particular Slack channel. Claude follows the tone and terminology rules stored there. A brand voice rule, such as using sentence case in headlines, therefore needs to be saved only once, and it then applies to every later draft in that channel. Saved entries cover everyone's threads in the channel, not only those of the person who saved them.